**We're putting together a deck on our machine learning work. I heard Tech Innovation in the theme-factory skill is meant for that sort of thing. True?**

True. AI/ML (artificial intelligence and machine learning) presentations are among the uses named for the Tech Innovation theme, which belongs to the theme-factory skill in Anthropic's anthropics/skills GitHub repository. Under "Best Used For", the theme file lists five:

- tech startups
- software launches
- innovation showcases
- AI/ML presentations
- digital transformation content

That list is in line with the theme's description as a bold, modern, high-contrast design for cutting-edge technology presentations, so a machine learning deck falls within its listed uses.